The BusyCal plugin for Claude changes existing items with separate tools for events and for tasks. Events have three: `update_event`, `move_event` and `delete_event`. Tasks have five: `update_task`, `defer_task`, `complete_task`, `uncomplete_task` and `delete_task`. Both kinds of item can therefore be updated and deleted, while moving is named only for events, and deferring, completing and uncompleting only for tasks. The changes are made through BusyCal on the user's Mac.